**Q: I'm worried that a broken server will game my performance gate. If half the calls error out instantly, won't that drag the percentiles down and pass the MCP Inspector's latency check?**

It won't. The MCP Inspector's latency thresholds (`--load-max-p50`, `--load-max-p95` and `--load-max-p99`) judge only the successful calls, so a run where half the calls fail instantly can't pass on the speed of its failures. `--load-min-throughput` works the same way: it counts only calls that succeeded, reported as `okThroughput`.

When no call succeeded at all, the run has no latency to compare, and it fails. To limit the share of failed calls as well, add `--load-max-error-rate` beside the latency flags.